**I'm new to the Masnet plugin. If I tell Claude "remind me about this tender" or "put these in a folder", which part of it handles that?**

Those requests go to the `masnet-acciones-y-propuestas` skill. Masnet is a Claude plugin for Chile's public procurement, and this skill is the one for doing things in Masnet on the person's behalf. It applies when you ask to note something, to be reminded of something, to mark tenders or save them in a folder, to save a filter, or to undo an action. The plugin leaves notes, reminders and marks with your authorization, and those can be undone for 24 hours.